**Translating my Python deployment script to raw HTTP: any fields to rename?**

*It currently calls `client.beta.deployments.create(...)` for a Claude Managed Agents scheduled job.*

None. The keyword arguments `name`, `agent`, `environment_id`, `async_tools`, `initial_events` and `schedule` become JSON keys with identical names. You post them to `/v1/deployments` with four headers, including the beta header that the Python SDK was adding automatically:

```bash
curl -fsSL https://api.anthropic.com/v1/deployments \
  -H "x-api-key: $ANTHROPIC_API_KEY" \
  -H "anthropic-version: 2026-10-21" \
  -H "anthropic-beta: managed-agents-2026-04-01" \
  -H "content-type: application/json" \
  -d @- <<EOF
{
  "name": "Hourly monitor",
  "agent": "$AGENT_ID",
  "environment_id": "$ENVIRONMENT_ID",
  "async_tools": {"type": "enabled"},
  "initial_events": [
    {"type": "user.message", "content": [{"type": "text", "text": "Run the hourly check."}]}
  ],
  "schedule": {"type": "cron", "expression": "0 * * * *", "timezone": "America/New_York"}
}
EOF
```